List Dreams, the beta `GET /v1/dreams` endpoint, can be called directly on the Claude API at `api.anthropic.com` with curl. The request carries the version header, the dreaming beta header, and the API key as a bearer token read from the `ANTHROPIC_API_KEY` environment variable.

```bash
curl https://api.anthropic.com/v1/dreams \
    -H 'anthropic-version: 2026-10-21' \
    -H 'anthropic-beta: dreaming-2026-04-21' \
    -H "Authorization: Bearer $ANTHROPIC_API_KEY"
```